Someone who wants to analyze cryptocurrency markets with Claude can find a plugin for that job in the Claude marketplace, under the tagline "Real-time crypto market and on-chain data analysis." According to its own description, the plugin supplies professional tools for comprehensive analysis of the cryptocurrency market. The plugin is CoinMarketCap, its description uses the name CoinMarketCap MCP, and it can be added to Claude from its marketplace page.